The back end moves first and the browser follows in this part of Claude Platform OAuth, which is in beta. Your server sends the authorization parameters directly to `auth.claude.com`. The response supplies a `request_uri`, and your app then uses that value when it redirects the person's browser. The server-side step is a pushed authorization request, abbreviated PAR and defined in RFC 9126, and Linked billing requires it.